**`computer_20251124` worked last week on Claude Opus 4.8, so surely it's recent enough for Claude Opus 5.6?**

It isn't. Claude Opus 5.6 supports computer use through the `computer_toolset_20260801` toolset, and any version before that returns a 400 error. That covers `computer_20251124` as well as the older `computer_20250124`.

The failure is easy to recognize on the Claude API. The error message begins with this text and names the tool type that was rejected:

```text
'claude-opus-5-6' does not support tool types:
```

To fix the request, replace the old entry with `{"type": "computer_toolset_20260801"}`, leave out `name` and the display dimensions, and drop the earlier version's beta header. Your agent loop then needs updating for the toolset, starting with reading the action from each `tool_use` block's `name`.